Compaction is a context lifecycle lever that fires when a run's input reaches a chosen token count. Anthropic measured it on Claude Sonnet 5 on August 19, 2026, against baselines that had prompt caching and input trimming but no lever. With a 50,000-token trigger on the 20-issue triage job, it ran a single time, close to the end of each run, and cost 7% less than the $0.42 USD baseline, which counts as no change under a 10% cutoff. With an 80,000-token trigger on the long job, it cost 32% less than $1.09 USD.